Reads made by a script or program are invisible to Claude Code, so in Claude Desktop on 3P the limits on what shell commands read are partial. Inside Claude Code's sandbox, most reads in user folders get refused. Outside it, Claude Code can only ask about a read it notices, and it does not ask when Auto mode's check is running on Anthropic's API and settles the matter itself. This is how shell commands in Code sessions behave under the key `blockReadsOutsideWorkingDirectories`.